Claude for Manufacturing's approval-gates file describes its reason for limiting a blanket yes as practical, not procedural. It offers two examples: "restore the leading zeros" and "pick one of two duplicate work orders." Both are called fixes, yet only one of them is safe. The file concludes that a yes reaches only what a person could see when they said it, which is why an approval like "same for everything else" stops at what was shown.